Suppose something odd happened three weeks ago in an application that calls Claude through Amazon Bedrock's `bedrock-mantle` endpoint. Looking into it depends on still having the activity logs, and a rolling window of 30 days or more, as Anthropic recommends, would cover that date. The same history shows usage patterns. Claude in Amazon Bedrock emits its logs to both CloudWatch and CloudTrail.